**`set_permission_mode()` and `set_model()`**

`set_permission_mode(mode)` and `set_model(model)` are async methods of the Python Agent SDK's `ClaudeSDKClient` that reconfigure the current session. The first changes its permission mode, and the second changes its model. Calling `set_model(None)` resets the session to Claude Code's default model. If the session is in `auto` mode and the new model doesn't support auto mode, the session changes to `default` mode.

```python
async def set_permission_mode(self, mode: PermissionMode) -> None
async def set_model(self, model: str | None = None) -> None
```